**One long step with no natural checkpoints**

Suppose an MCP tool runs a single 12-minute installation. By default, Claude Code ends a call over HTTP after five silent minutes, and this job has no finished parts to announce along the way. Elapsed time solves the problem, because the count of seconds rises at each check. In the MCP Python SDK, add `import asyncio`, and place the lines below inside an `async def` tool with a `ctx: Context` parameter. The loop also needs a cap on total waiting, which is not shown. The call that keeps Claude Code waiting is `ctx.report_progress`.

```python
await start_install(version)
seconds = 0
while not await install_finished():
    await asyncio.sleep(30)
    seconds += 30
    await ctx.report_progress(seconds)
```